**`/loop` modes in Claude Code 2.1.248**

The `/loop` command in Claude Code changed in version 2.1.248 so that two of its behaviors are always available. One is self-paced dynamic mode. The other is the autonomous default that applies when the command is given no prompt. The change covers sessions running on Bedrock, Vertex and Foundry as well.